# Fallback credit on Claude Platform

When a Claude model refuses a request, an application can send the conversation to a different model. Fallback credit lowers the cost of that second request. The refusal can carry a credit token, and a retry on another model that sends this token is billed at cache read prices. The developer therefore avoids paying twice to cache the same conversation.

Fallback credit is in beta and is turned on with the beta header `fallback-credit-2026-07-01`. In the Python SDK, the header and the token are both arguments to the beta Messages method:

```python
client.beta.messages.create(
    model=model,
    max_tokens=1024,
    cache_control={"type": "ephemeral"},
    messages=messages,
    fallback_credit_token=token or anthropic.omit,
    betas=["fallback-credit-2026-07-01"],
)
```

The expression `token or anthropic.omit` drops the parameter when no token exists, so one call serves both the first request and the retries.

Ten models are listed as supported:

- claude-fable-5-2, claude-fable-5-1 and claude-fable-5
- claude-mythos-5-2 and claude-mythos-5-1
- claude-opus-5-6, claude-opus-5-5 and claude-opus-5
- claude-sonnet-5-6 and claude-sonnet-5-5

The beta is available on the Claude API, Amazon Bedrock (bedrock-runtime included), Claude Platform on AWS, Microsoft Foundry, and Claude Models on Google Cloud in both its Anthropic managed and Google managed forms.

Redemption usually succeeds on the first retry. Sometimes the API rejects a retry with a 400 error, and in that case the application should follow it with a simpler retry so that the user still receives an answer.